# How to Confirm a Destructive Operation in a Slash Command

A Claude Code slash command that deletes data can ask for confirmation first by using AskUserQuestion, a tool that shows the user a question with options to pick from. The steps below follow the "Simple Yes/No Decision" pattern (Pattern 1) in the interactive-commands reference of the command-development skill, which belongs to the plugin-dev plugin in anthropics/claude-plugins-official.

**1. List the tools in the frontmatter.** Frontmatter is the YAML block at the top of the command's Markdown file. The example commands in the reference name `AskUserQuestion` in the `allowed-tools` field next to the tools that act on the answers. The deletion example pairs it with `Bash`:

```markdown
---
description: Command with confirmation
allowed-tools: AskUserQuestion, Bash
---
```

**2. State what will be deleted.** The question names the loss directly and offers two options under the header "Confirm":

```markdown
Question: "This will delete all cached data. Are you sure?"
Header: "Confirm"
Options:
  - Yes (Proceed with deletion)
  - No (Cancel operation)
```

**3. Describe each option.** The words in parentheses are the option descriptions. The reference recommends limiting a description to 1-2 sentences, using it to explain what the option means and to mention key benefits or trade-offs, so the user decides with the relevant information. Here "Proceed with deletion" and "Cancel operation" spell out the consequence of each answer.

**4. Write both outcomes.** The command body gives instructions for each answer:

```markdown
If user selects "Yes":
  Execute deletion
  Report completion

If user selects "No":
  Cancel operation
  Exit without changes
```

Choosing "No" leaves the cached data as it was, and choosing "Yes" ends with a report that the deletion finished.